# Decision guide: your Claude platform decides whose rules apply and whom to ask about ZDR

Start by identifying where your requests to Claude run, then follow the matching branch.

**Amazon Bedrock or Claude Models on Google Cloud (Google managed).** The cloud provider is the data processor here, not Anthropic. Look in that platform's own data retention and compliance documentation for the equivalent controls.

**The Claude API (`api.anthropic.com`).** Anthropic is the data processor. Requests for zero data retention (ZDR) go to the Anthropic sales team.

**Claude Platform on AWS or Claude Models on Google Cloud (Anthropic managed).** Anthropic is again the data processor, but the person to contact for ZDR is your Anthropic account representative.

**Claude in Microsoft Foundry.** Anthropic is the data processor. Foundry has its own guidance on Legacy ZDR, which also says where ZDR is enabled.

Similar names lead to different branches. Claude Platform on AWS and Amazon Bedrock have different data processors, and so do the Anthropic managed and Google managed Google Cloud offerings.

Next, count your organizations. On the Claude API, Claude Platform on AWS, and Claude Models on Google Cloud (Anthropic managed), ZDR is an organization-level setting. The Anthropic account team has to turn it on for every new organization, and sharing an account with a ZDR organization does not extend it.

Finally, be clear about which ZDR you mean. This guide describes legacy zero data retention (Legacy ZDR). A separate arrangement, Enterprise Frontier Safeguards zero data retention (EFS ZDR), is in beta. While it rolls out, Anthropic's documentation uses plain "ZDR" for Legacy ZDR outside the Enterprise Frontier Safeguards guide.